**`anthropic-version` and `anthropic-beta` headers on Create a Memory (Amazon Bedrock)**

`anthropic-version` and `anthropic-beta` are optional headers on the Claude API's beta Create a Memory endpoint on Amazon Bedrock, which creates a memory (a text document at a path) inside a memory store. `anthropic-version` is a string, and `anthropic-beta` is an array of AnthropicBeta values. The example curl request for this endpoint sets them as follows:

```bash
-H 'anthropic-version: 2026-10-21' \
-H 'anthropic-beta: managed-agents-2026-04-01' \
```